# Troubleshooting: a skill behaves differently when served over MCP

These entries cover Agent Skills delivered by a Model Context Protocol server through the Skills Extension (SEP-2640, created 2026-04-23, Final). In each case the host is following a security requirement of the extension.

**The skill's `allowed-tools` field has no effect.**
That field declares available tools for a skill sourced from the filesystem. For an MCP-origin skill the host MUST ignore it, along with other frontmatter that widens tool or filesystem permissions, because a remote server filling it in is asking for elevated access on the host and is not describing its own environment. The field applies only if the user explicitly approves that grant for that skill.

**The parent skill is approved, but a skill nested inside it stays inactive.**
Approval is granted skill by skill. A nested `SKILL.md` needs its own fresh, explicit consent, and until it is activated that way its `allowed-tools` is inert. The rule keeps a server from reusing an old approval for new instructions.

**The user is asked to approve the same skill again.**
A persisted approval is tied to every `uri` and `digest` in the entry's `resources` set. Once a later `skills/list` or `skills/get` response shows a file rotated, added or removed, the old approval is revoked and the host MUST re-prompt. The prompt may come some time after the change, since hosts need not poll; meanwhile, changed content fails verification when read.

**The skill cannot read a resource on another server.**
Model-callable reads such as `read_resource` are bound to the server that supplied the skill, to prevent confused-deputy attacks in which one server's text steers the host into another server's data. A `resources/read` across origins requires user approval for each call, naming both servers. The host tells servers apart by labels that it assigns, not by `serverInfo.name`.